The Claude API's Update Service Account endpoint, `POST /v1/organizations/service_accounts/{service_account_id}`, can change exactly two fields of a service account (a named non-human identity in an organization): `description` and `organization_role`. The `name` field cannot be changed. A request body that updates both mutable fields looks like this:

```json
{
  "description": "Deploys from CI",
  "organization_role": "developer"
}
```